Forty test calls through a Claude-based pizza-ordering assistant left forty full conversation records on disk. The developer hovers over the stage-all button and wonders whether those records belong in version control.

In an eval built with the claude-api skill's `/claude-api build-eval` command, those records are the transcripts. They sit in `traces/` under `.claude/hillclimb/<flow>/`, where `<flow>` names the part of the app being measured. The recommended commit leaves them out, using this `.gitignore` pattern:

```
**/traces/
```

The runner, inputs, grader and the rest of the flow directory still go in, so the eval can be rerun later. A second option commits `traces/` as well, and it is worth choosing only when the transcripts are themselves evidence that the team wants in the repo. The pizza developer just wants a score he can reproduce, so he ignores the folder.